Rafael, a business lead, reached the end of a setup interview between meetings. He suspects he missed a few questions and does not want to find blanks weeks later.

The cold-start-interview skill of the ai-governance-legal plugin, in Anthropic's claude-for-legal repository, includes a review step for this. Before writing the practice profile, the configuration that the plugin's other skills read, Claude is told to list any questions that were skipped or answered with placeholders. The wording is: "Before I write your configuration, here's what's still open: [list]. Want to fill any of these now, or leave them as placeholders?" Claude then waits for the answer.

The skill forbids writing a profile with silent gaps. Every placeholder should be a deliberate choice by Rafael to skip, rather than a question that scrolled past.